# Briefing: What the roadmap-update Skill Asks For

**Subject.** The roadmap-update skill, part of Anthropic's product-management plugin in the GitHub repository anthropics/knowledge-work-plugins, helps users update, create or reprioritize a product roadmap. This briefing covers its instructions on presentation, risk and update rhythm.

**Presentation.** Claude is told to produce output that is clear and easy to scan, and the skill notes that tables suit roadmap items well. Each status is a text label drawn from this set: **Done**, **On Track**, **At Risk**, **Blocked**, **Not Started**.

**Dependency risk.** In the skill's words, dependencies "are the biggest risk to roadmaps." Claude is instructed to surface them explicitly.

**Capacity risk.** Capacity issues are to be flagged early. If a roadmap holds more work than the team can handle, the skill wants Claude to say so. It also holds that a team does better to commit to fewer things and deliver reliably than to overcommit and disappoint.

**Update rhythm.** To avoid what it calls "roadmap whiplash," the skill advises setting a threshold for change instead of revising the roadmap for every piece of new information. Updates should be batched at natural cadences, such as monthly or quarterly, unless something is truly urgent.

**A number to watch.** Teams are advised to track how often their roadmap changes. The skill warns that frequent changes may signal an unclear strategy rather than good responsiveness.